`production_day` and `started_at` are required fields in the downtime record contract of Anthropic's claude-for-manufacturing plugin, and a defect in either blocks that row in `daily-production-report`. Without `production_day`, the row cannot be attributed to a day, and guessing moves output between days. A `started_at` that is naive (carrying no time zone) or unresolved blocks the row per rule 4 of the shared contract rules. The contract's sample record shows valid forms:

```yaml
started_at: 2026-09-08T09:12:00-04:00
production_day: 2026-09-08
```